Whether Chrome integration is on in a session that `claude remote-control` starts for one of your project threads depends on your saved Chrome default, unless that session is in `bypassPermissions` mode. Outside that mode, Claude Code applies the same setting it uses for interactive CLI sessions. That setting is the Boolean global config key `claudeInChromeDefaultEnabled`, stored in `~/.claude.json` and unset by default.